**Q: `builtinToolPolicy` entry for `CronCreate` had no effect on our third-party Claude Desktop deployment. Typo or bug?**

Probably neither, if the devices run a version older than v3.1623.0. Before that release, `builtinToolPolicy`, the policy setting for built-in tools, dropped entries for some tool names, such as `CronCreate` and `LSP`.

Claude Desktop v3.1623.0 (2026-10-20) changed the setting in third-party (3P) deployments to accept every built-in tool name that Claude Code publishes. On that version or later, an entry for `CronCreate` or `LSP` is no longer dropped. Check the version installed on the affected devices, and use the tool name as Claude Code publishes it.